An IT administrator at a logistics company set up Claude Code configuration centrally in the company's claude.ai Team organization. Most engineers picked it up, but one build engineer's sessions behave as though nothing had been configured. That engineer authenticates with an Anthropic Console API key instead of a claude.ai account.

The central configuration is Claude Code's server-managed settings, an organization-level control offered on the Team and Enterprise plans. Server-managed settings configured in a claude.ai Team or Enterprise organization don't reach a session that authenticates with a Console API key, so the engineer's sessions never receive them. The administrator should check how each person authenticates and plan separate coverage for the API key sessions. The managed settings file is a different Claude Code feature, and it works on every provider, including the Anthropic Console.